**Which variables belong in `.env` for self-hosted Claude Managed Agents on Docker Compose? And should my setup script regenerate the file every run?**

Five variables go in the file, which sits beside `docker-compose.yml`. This command writes them:

```bash
(umask 077; set -C; cat > .env) <<EOF
CMA_PG_USER=cma_server
CMA_PG_PASSWORD=$(openssl rand -hex 32)
ANTHROPIC_API_KEY=sk-ant-...
CMA_SERVER__API_KEY=$(openssl rand -hex 32)
CMA_STORE__CREDENTIALS_ENCRYPTION_KEY=$(openssl rand -base64 32)
EOF
```

In order, they are the database role, the database password, the Claude API key for model calls, the server API key that applications send, and the key that encrypts the server's stored secrets. Afterward, open the file in an editor and swap `sk-ant-...` for your real key.

Don't regenerate it each run. When a `.env` from an earlier run exists, keep it and skip the command.